**Glossary of four Managed Agents request terms**

The terms below come from the request bodies of Claude Managed Agents (beta, header `anthropic-beta: managed-agents-2026-04-01`).

**Agent reference.** The value of the required `agent` field, which CreateSession and CreateDeployment both accept in identical shapes. A bare string such as `"agent_abc123"` is shorthand for that agent's latest version. The object `{type: "agent", id, version}` names one specific version. The object `{type: "agent_with_overrides", id, version?, ...}` names an agent and adds session-local overrides.

**Environment.** The resource that sessions and deployments point to through `environment_id`. A CreateEnvironment body has four top-level fields: `name`, a string that must be present; `description`, an optional string; `config`; and `metadata`, a set of key-value pairs such as `{"key": "value"}`.

**Environment config.** The `config` object within CreateEnvironment. Its `type` is either `cloud` or `self_hosted`. Its nested `networking.type` is either `unrestricted` or `limited`, and `networking` is a union whose full shapes are defined in the SDK types. A `packages` object sits beside them:

```json
"config": {
  "type": "cloud",
  "networking": { "type": "unrestricted" },
  "packages": { }
}
```

**Deployment.** A resource that fires sessions on a schedule. CreateDeployment requires two fields, `agent` and `environment_id`, so a deployment ties an agent reference to an environment. The times at which it fires come from `schedule`:

```json
"schedule": {
  "type": "cron",
  "expression": "0 20 * * 5",
  "timezone": "America/New_York"
}
```